**A new hire and Claude Code compared: onboarding at the MacCoss Lab**

Brendan MacLean, principal developer of the Skyline protein analysis software at the University of Washington's MacCoss Lab, applied his method for training developers to Claude Code. Anthropic's article on his work sets out where the two cases match and where recorded context differs from what people remember.

**The starting point is the same.** A new hire is not handed a 700,000-line codebase with results expected on day one. The newcomer gets a contained project, is walked through it, and takes on more as understanding grows. MacLean's lesson after 17 years of onboarding is that the context built with Claude develops in this manner too.

**Orientation and conventions are written down for Claude.** MacLean records them in skills, an open format for giving agents capabilities and expertise. His skyline-development skill introduces Claude to the project and its documentation. His version-control skill holds Skyline's own conventions for commits and PRs (pull requests).

**The end state is parallel.** Engineers who know a codebase well enough can work across its branches and time points. The article states that Claude can do the same, on the condition that it has sufficient context and direction.

**Persistence is where the cases part.** People leave an academic lab when degrees, postdocs and internships end. The article contrasts their institutional knowledge with AI context, which, once built, every contributor can use and which endures for the project's whole lifetime in a way that human knowledge never does. That context has to be maintained deliberately, and MacLean's advice is to "version it, grow it, maintain it."